Generating an app deeplink in Zoom is handled by an API named "Generate an app deeplink", and two classic OAuth scopes are associated with it. According to `classic-scopes.md`, the list shipped with the partner-built Zoom plugin for Claude in Anthropic's knowledge-work-plugins repository, both appear under the heading Special and neither lists any other API. Their names are `app:deeplink:write` and `app:deeplink:write:admin`.